**`\u003c` and `textContent` for embedded JSON**

`\u003c` is how the character `<` is written when a custom eval or hillclimb page (an extra HTML view beside `report.html` in the `claude-api` skill's eval tooling) embeds its data as JSON in a `<script>` block. The page's JavaScript then renders that data with `textContent` and never with `innerHTML`, because content read from disk is data and must not become markup.

```html
<p id="out"></p>
<script>
const data = {"text": "\u003cb>model output\u003c/b>"};
document.getElementById("out").textContent = data.text;
</script>
```